Contracts were signed on Monday, and by Tuesday the team behind a veterinary clinic scheduling assistant was sending the new clinic chain's traffic through the Claude workspace where Anthropic's added safeguards are switched on. Some calls came back refused, although the same code ran fine elsewhere.

The missing piece is onboarding. On Claude Platform, onboarding a customer to Enterprise Frontier Safeguards (EFS) means asking Anthropic to approve that customer's user profile, the record that stands for one customer of the platform. Until the approval exists, Anthropic can refuse the customer's requests in a workspace with EFS on.

The team should take the clinic chain's traffic out of that workspace, check its eligibility, create and mark its user profile, and wait for Anthropic's approval before routing it back.